**Reference Catalog: The 44 Skills of Anthropic's Small Business Plugin**

The Small Business plugin in the anthropics/knowledge-work-plugins repository divides its 44 skills into seven groups. The table gives each group, its size and its members.

| Group | Count | Skills |
|---|---|---|
| Finance | 12 | ap-processor, cash-flow-snapshot, close-month, invoice-chase, month-end-prep, pay-the-bills, payroll-prep, plan-payroll, report-builder, report-pack, tax-prep, tax-season-organizer |
| Sales & leads | 8 | call-list, crm-autopilot, grow-pipeline, lead-finder, lead-triage, outreach-composer, reactivate, speed-to-lead |
| Marketing | 8 | ad-manager, canva-creator, content-strategy, growth-pulse, marketing-monday, review-reputation, seo-ai-visibility, social-content-engine |
| Customers & proposals | 4 | contract-review, grant-rfp-writer, proposal-builder, ticket-deflector |
| Operations & hiring | 5 | hiring-screener, inbox-manager, inventory-planner, job-post-builder, restock |
| Briefings | 2 | business-pulse, monday-brief |
| Setup & building | 5 | smb-onboard, smb-router, brand-style, build-agent, build-connector |

Eleven of these skills are of a special kind: they are workflows that chain other skills together, and each step has an approval checkpoint. Two members of the Finance group, close-month and plan-payroll, are examples.

The skills are reached through ordinary requests. Money questions can be phrased as "Can I make payroll?", "Cash forecast", "Close the books" or "1099s". Three further requests customize the plugin itself. "Update my brand" puts the business's colors and logo on every page, working from one link. "Automate this" turns a repeated task into a named skill. "Connect to my ERP" connects a tool that has no official connector.